Claude Sonnet 4.5 is a Claude model that launched on September 29, 2025. In its launch description, Anthropic called Claude Sonnet 4.5 its best model for complex agents and coding and credited it with the highest intelligence across most tasks. Those rankings describe Anthropic's model lineup as it stood on the launch date.